Diego clicks a link to an HTML sales report in a WSL session in the Code tab of Claude Desktop. The preview opens in the Browser pane with blank boxes where the charts belong, and a notice above it says that scripts don't run.

That wording points to a fixed order of steps, which applies to SSH sessions as well. Before Claude Desktop v4.23118.0, these previews didn't run scripts, so Diego first updates Desktop and opens the file again. If Desktop is current and the notice remains, he restarts Desktop. Should it survive the restart too, his organization may have turned scripts off, and his administrator is the person to ask.

If Diego dismissed the notice before reading it, opening the file again makes it reappear.